**Decision guide: turning on MCP file transfers in Claude Desktop on third-party (3P)**

Claude Desktop on third-party (3P) lets users have Claude send a session's files to certain Model Context Protocol (MCP) servers and save the files that come back. The servers involved are the http servers listed in `managedMcpServers`. Three questions help an admin decide whether to enable this.

**1. Is every http server in `managedMcpServers` trusted?**
This question comes first because the two file-transfer settings, `mcpFileUploadsEnabled` and `mcpFileDownloadsEnabled`, each apply to all of those servers at once. Turning on either one is only for setups where admins trust each of those servers. If even one http server on the list is not trusted, both settings should stay off.

**2. Which direction is needed?**
Both directions start out off, and they are switched on separately.

- When users need Claude to send a session's files to the servers, the setting is `mcpFileUploadsEnabled`.
- When users need to save the files the servers send back, the setting is `mcpFileDownloadsEnabled`.
- When users need to send a file and then keep a returned one, both settings are required.
- When neither is needed, the defaults already leave sending and saving off.

The trust condition from the first question holds for a setup that enables only saving just as it does for one that enables only sending.

**3. What kind of sessions do users run?**
File transfers are not available in SSH and WSL sessions. Enabling the settings does not give users in those sessions the ability to send or save files with the managed servers.